Data sharing controls whether most projects can call Claude Opus 5.6 on Claude Models on Google Cloud (Google managed). While it is off, requests fail with a 403 error whose message includes `requires data sharing`, except in projects approved to use the model with zero data retention. Enabling it satisfies the model's retention requirement, and it also lets Anthropic access your prompts to Claude Opus 5.6 and the model's responses. Anyone who needs zero data retention should keep it off and reach out to their Google Cloud or Anthropic account team.